Suppose an application assembles its own `messages` array and sometimes changes, reorders or removes an earlier message. After a move from Claude Fable 5.1 to Claude Fable 5.2, such an edit ahead of a thinking block produces a 400 error that says `The block is bound to a different conversation`. The mechanism behind the error is the API's prefix check, which looks for changes in `system`, `tools` and earlier messages. To learn whether your code edits history this way, run the test for the prefix check that Anthropic's migration guide for Claude Fable 5.2 provides.